**Building a coding assistant that runs on your side**

A coding assistant on the Claude API usually has to do two things: issue a series of shell commands in a session that holds its state, and open source files to read and change them. The first need matches the bash tool, and the second matches the text editor tool. Anthropic supplies their schemas and doesn't run the calls. As client tools, they depend on your application to perform each operation and report back with a `tool_result` block.